**Claude Sonnet 5 formats the first section as I asked, then ignores the rest. Fix?**

State the scope outright. Claude Sonnet 5 takes prompts literally, particularly at lower effort levels, so an instruction that seems tied to one section won't be silently carried over to the others. When you want a rule applied broadly, say how far it reaches:

```text
Apply this formatting to every section, not just the first one.
```

The pattern carries to other tasks. If you demonstrate a change on one table row, one function or one file and want it everywhere, write that it covers all rows, all functions or all files. Claude Sonnet 5 does not infer a wider request that was never made.